**I figured the coding agent in Anthropic's re:Invent 2025 demo writes the complete Lambda handlers first and then deploys the infrastructure. Correct?**

No, the sequence runs the other way. The template prompts/BUILD_PLAN_TEMPLATE.md in the archived riv2025-long-horizon-coding-agent-demo repository splits the backend into two steps:

```
Phase 2a: CDK infrastructure + stub Lambda handlers → commit & push
Phase 2b: Wait for CI/CD deployment, then implement full handlers
```

In Phase 2a the agent writes the CDK infrastructure together with stub, or placeholder, Lambda handlers, then commits and pushes. Phase 2b begins with waiting for the CI/CD deployment, and only after that does the agent implement the full handlers.